**Q: Does the gap between sessions of one Claude Managed Agents agent change what I pay?**

It can. A session's first request reads the agent's shared system prompt and tools from the cache when another session of the same agent ran in the previous 5 minutes. Anthropic's per-chart costs for Chartography, a chart-reading benchmark, assume that kind of routine use.

For a chart run on its own, add about $0.12 USD with Claude Fable 5.1, or about $0.03 USD with Claude Opus 5 or Claude Opus 5.5. As an example, Opus 5.5 at `low` effort cost about $0.03 USD a chart in routine use, so an isolated chart roughly doubles that. The quoted costs also exclude sandbox time, which added under 1% in the August 2026 runs.